**Detecting one specific Claude API failure in Rust**

Sometimes a Rust program must react to one exact failure, for example an enforced spend limit being reached, rather than to a general kind of error. The Claude API Rust SDK exposes the API error's code for that check. Compare it with `Some(&code)`, because the result is optional. The method that supplies it is `error_code()`, shown here as a guard in a match arm:

```rust
Err(CallError::Api(error))
    if error.error_code() == Some(&anthropic::error::ErrorCode::EnforcedSpendLimitReached) =>
{
    eprintln!("Hit the spend limit: {error}");
}
```